**I'm our Global Administrator and I already have a Claude login. What's the quickest way to approve Microsoft 365 for the company?**

Do it from Claude. Open the Connectors directory at claude.ai/customize/connectors, select **Microsoft 365**, and use the button that connects your account, such as **Connect** or **Add**. If asked which account to connect, choose **Work or school account**, then sign in with your administrator account. Microsoft lists the permissions; review them, tick the checkbox that consents on behalf of your organization, and accept. Your own account ends up connected, and others in your tenant can connect without seeing a permissions approval prompt. The approval covers the whole Microsoft tenant and can include permissions to change content, so choose what Claude can do promptly.